**Why a Zapier API ID is never guessed**

Gmail's identifier on Zapier is `GoogleMailV2CLIAPI`; the plausible-looking `GmailCLIAPI` is wrong, an example that comes from Zapier itself. Anthropic's small-business plugin, in its build-connector skill, forbids building the `selected_api` value by guesswork and requires taking it word for word from a lookup. The same lookup, given the product's exact name, reports the app's category and how many read, write and search actions it has, while an empty response shows the app is absent from Zapier. That lookup is `discover_zapier_actions`.